# Worked example: a long export meets the session budget

A team runs a Claude Managed Agents session (beta, header `managed-agents-2026-04-01`) with async tools and a session budget. One of the agent's scripts asks an MCP server for a large data export.

**The export starts.** The MCP server runs the call as an MCP Task, which can exceed the usual time limit for an MCP tool and stay open for up to 24 hours. The agent moves on to other work, and the script is due to get the result when the task ends.

**The export runs.** The client sees the events of an ordinary MCP tool call, with `agent.mcp_tool_result` still to come when the call ends. The thread stays `running`, so runtime accrues. The MCP server reports progress, but the agent can't see it.

**The session reaches its cap.** A second script on the thread has a different call running that isn't an MCP Task. Open scripts and their open calls can continue, and they add to the list cost until they end. The team allows a call that was awaiting approval, and it still runs.

**The second script asks for more.** New calls don't run at the cap, so its first new call gets an error. It makes another, and the server ends that script once its open calls have results.

**The team interrupts.** Anthropic's server ends the export script, closes the call with an error result and sends the MCP server a cancel request. A task that asked for input would also have drawn a cancel request, because a session can't give input. No request is sent when the call hits its time limit, a status check is rejected or status checks keep failing. The export might still complete on the MCP server.